**Reading the Recent errors list**

*I saw Inference hooks failures this morning, and now the list is empty. Also, how do I tell whose fault an error was, and can I see the prompt that failed?*

**Recent errors**, on the Inference hooks settings page in Claude Enterprise, is short-lived. It holds the 10 newest failures and empties one hour after the last of them, which would explain a blank list.

Every entry gives the time, an error type, and a category. The category `webhook_error` indicates trouble with your AI security server's endpoint or the connection to it, while `relay_error` indicates a failure inside Anthropic's systems.

The prompt isn't available there. Entries never contain request content, and they never show your endpoint URL either.